"Not found" is what a solo developer of a trivia-game host keeps getting for flagged messages, whichever ID she tries. She has copied the IDs by hand twice and suspects that the messages were deleted. Her `.env` file loads the same key that powers the game itself on Claude Platform.

That key is the likely culprit. On Claude Platform, reading a flagged message through the Safety Cases API with a Developer API key returns a 404 error, which is easy to mistake for a missing message. The read needs an access token for flagged messages.

She obtains that token and sends it with the request. Since `ANTHROPIC_API_KEY` holds her Developer API key, she unsets it, and she does the same with `ANTHROPIC_AUTH_TOKEN` if it holds some other credential:

```bash
unset ANTHROPIC_API_KEY ANTHROPIC_AUTH_TOKEN
```